Customers that want AWS to act as their data processor, or that want inference to stay in a supported geography, have an option that Anthropic describes as suited to them. With it, developers reach Claude models by way of AWS's own service, and select models are included in AWS GovCloud (US). The option is Claude on Amazon Bedrock.